# Design note: why a mod's hooks matter in Claude Code

Most parts of a Claude Code plugin have less influence than a mod does, and the reason is where the mod runs: inside Claude Code, where it observes all prompts and tool calls, can edit them, and can decide a tool call before any permission prompt. The events a mod subscribes to appear on the `hooks:` lines of `claude plugin validate`, and they fall into three concerns.

**What runs.** A `tool.call` hook sees every tool call and may change it, for example by editing a Bash command before execution. A `tool.check` hook may approve or deny the call before the user is asked, including approving a Bash command without a prompt.

**What Claude reads.** A `prompt.submit` hook sees every prompt and may change it. A `session.append` hook may rewrite conversation rows before they are stored, such as swapping out a tool result's text. Two kinds of row are exempt: those the built-in guard (a policy mod loaded ahead of users' mods) passes over, and those holding a skill from an MCP server. A `skill.prompt` hook may edit a skill's text before Claude gets it, and this one does extend to skills from MCP servers. Where the guard loads, a `skill.prompt` hook in a user's mod doesn't run by default.

**What the user sees.** `ui.render{component=AskUserQuestion}` lets a mod redraw the dialog in which Claude asks the user something, for instance placing its own text above the question.

One annotation narrows a hook's scope. If `(default matcher key: plugin)` follows a hook on the line, that hook skips the controls and drawings of other mods.